# Troubleshooting: the retry succeeded but no fallback credit applied

**Symptom.** After a refusal on the Claude API, your retry on another model sent the fallback credit token and was served, but at the normal price.

**Where to look.** With the beta `fallback-credit-2026-07-01`, the outcome is reported in `usage.fallback_credit`. Streaming clients receive it twice, in `message_start` and in the last `message_delta`. It covers only the response that carries it, so read it from the retry in question. The token lasts 5 minutes from the refusal, and any fix must land in that window.

**Edit the body when `reason` is:**

* `body_mismatch`: a field, message, or beta isn't what the refused request had. Restore it, or leave out the assistant message you added.
* `variant_fields_present`: some settings aren't accepted by the fallback model. Delete the fields named in `remove_to_redeem`.
* `continuation_only`: server tools had run and the retry didn't continue the response. Add the refused `content`.

**Change the model or origin when `reason` is:**

* `invalid_target_model`: pick a model that is a permitted fallback for this refusal.
* `wrong_organization`, `wrong_workspace`, or `wrong_platform`: the token was issued somewhere else, so send the retry from the place that got the refusal.

**Resend as is when `reason` is** `temporarily_unavailable`. The API couldn't check the token, and the same request can be sent again.

**Stop trying when `reason` is:**

* `expired`: the 5 minutes are over, or a single-use token can't be used. Redemption is no longer possible.
* `reprice_unavailable` or `not_enabled`: the request was served with no credit and there is nothing to change. These two occur in both redemption modes, `strict` and `best_effort`.